**The key works by hand, but the clone fails unattended**

When Mei logs into her server and clones with an SSH key, she types a passphrase and it works. The clone that starts a Claude session on the same machine fails.

A Claude Code self-hosted runner, the process that runs cloud sessions in your network (public beta on Team and Enterprise plans), disables prompts in its built-in clone and fetch:

- `GIT_TERMINAL_PROMPT=0` stops git from asking for a username or password.
- `BatchMode=yes` stops SSH from asking for a passphrase or host confirmation. It is appended to `GIT_SSH_COMMAND` if you set one.
- `GCM_INTERACTIVE=never` stops Git Credential Manager from opening a sign-in dialog.

Mei needs a credential mechanism that works with no prompt at all. These settings cover the runner's clone and fetch; the runner doesn't pass them into the session's environment.